**The report builder waits for the eval runner**

The report builder in `/claude-api hillclimb` (claude-api skill) is meant to run once the round's eval runner, the program executing the cases, has exited. Started earlier, while results are still being appended, it scores the new variant on only the cases that have landed. `build-report.mjs` marks that row with a partial `N/M cases` badge. `build-report-lite.mjs` gives no badge and simply shows a smaller case count. Neither version should be published.